**Why hallucinations are hard to catch**

Hallucinations, meaning content that an AI model has made up, are hard to anticipate and hard to catch. The reason is that the wrong answer often looks exactly like it could be the right one. Anthropic, the maker of Claude, points to a second difficulty: hallucinations are becoming rarer, and as a result people often don't bother to check the AI's work.